A food truck operator needs fifteen captions and wants the last to sound as relaxed as the first. He also wants to know what happens if he says one of them sounds off.

Anthropic's Small Business plugin handles this in its canva-creator skill, which warns that tone tends to drift toward generic marketing copy when 12–20 captions are drafted in one pass. The skill gives Claude three instructions. Before drafting, Claude anchors on 2–3 voice markers from the brief, meaning short descriptions of tone such as "casual, friendly, uses light humor". While drafting, it re-reads the first draft caption before writing each new one. If the owner flags a voice mismatch on any caption, Claude re-reads that caption and flags it as the recalibration point for the remaining drafts.

A complaint about caption nine therefore shapes captions ten through fifteen as well.